The build has failed again, and a backend developer is staring at a terminal full of error output. He has been copying it into Claude in chunks and keeps missing lines. On a Mac, quick entry in Claude Desktop lets him hand over the window instead. Quick entry opens Claude from any app, and it can attach an application window's contents to a message.

He double-taps Option (the default shortcut, once enabled) and clicks the terminal window, which attaches its contents. He then adds context or a question, such as what he changed before the failure, and sends the message to Claude.

Window sharing depends on the macOS Screen recording permission, which he can review in System Settings > Privacy & Security. He also needs macOS 12 or later and Claude Desktop running, at least in the background.